**Q: Beyond the spec, I'd like to read the decisions behind the MCP Skills extension and find implementations. Is that material scattered around?**

It sits together in one GitHub repository, modelcontextprotocol/ext-skills. That repository holds the specification of the Skills extension (`io.modelcontextprotocol/skills`) for the Model Context Protocol (MCP), along with the documents of the Skills Over MCP Working Group, which maintains the extension. Three paths cover what you are asking about:

- `docs/implementations.md` is the implementations document.
- `docs/decisions.md` is the decision log, where changes to the extension are tracked.
- `docs/archive` contains archived design work.

The specification itself is at `specification/beta/skills.mdx`. Proposals and ongoing implementation work are tracked in the issues of the same repository.